**I'm analyzing a big dataset on our Slurm cluster through Claude Science and don't want it reloaded at every step. Can it stay loaded, and what does that do to my allocation?**

On a Slurm cluster connected with remote control, ask Claude to run the chat's code in one Slurm job. That keeps data loaded between steps.

The job uses your allocation until one of two things happens: it has been idle for half an hour, or it reaches its time limit. The limit is 8 hours unless you ask for a different one, so tell Claude if your work needs more or less time. Idle stretches shorter than half an hour still use the allocation.